**Briefing: the files behind brand-voice-enforcement**

The brand-voice-enforcement skill belongs to Brand Voice, Tribe AI's plugin for Claude Cowork, found under partner-built in the anthropics/knowledge-work-plugins repository on GitHub. Its job is to take brand guidelines that a user already has and apply them to sales and marketing content: load them, apply voice constants and tone flexes, validate the result and explain the choices. It names six files.

*Guidelines and settings*

- `.claude/brand-voice-guidelines.md` is the local guidelines file. Its path must be resolved against the user's working folder. A path relative to the agent's current working directory is ruled out, since in Cowork the agent runs from a plugin cache directory rather than the user's project. The check is skipped when no working folder is set.
- `.claude/brand-voice.local.md` holds enforcement settings and is read even when the guidelines came from somewhere else. `strictness` can be strict, balanced or flexible. When `always-explain` is true, every response includes brand application notes.

*Agent definitions*

- `agents/content-generation.md` defines the content-generation agent, which receives complex or long-form content.
- `agents/quality-assurance.md` defines the quality-assurance agent, which validates high-stakes content.

*References*

- `references/voice-constant-tone-flexes.md` covers the "voice constant, tone flexes" model (voice stays the same across content while tone adapts), the "We Are / We Are Not" table structure and the tone-by-context matrix.
- `references/before-after-examples.md` shows before/after examples per content type.